Client ID `8635ae1a-3e5d-44e8-a4ed-e0f614466f87` and the name `anthropic-cmek-client-us` identify Anthropic's multitenant application, the one that gets access to your Azure Key Vault key for Claude's customer-managed encryption keys (CMEK). This Azure CLI command creates its service principal in your Entra tenant:

```bash
az ad sp create --id 8635ae1a-3e5d-44e8-a4ed-e0f614466f87
```

Use this ID and name only. A different client ID or name that arrives by email or chat must never be used.